Orders still unfulfilled after their promise date are named on the watch list of the report built by Anthropic's business-pulse skill (Small Business plugin). For a connected Shopify store, Claude finds them by filtering `list-orders`; for a connected Square account, it reaches the Square orders API through `make_api_request`, and the results are handled the same way. Shopify's order counts, revenue and sales trend, measured as the current 7 days against the previous 7, come from `list-orders` along with `run-analytics-query`.